**Sessions only, or agents and environments too? I want to know how far the ZDR and HIPAA status for Managed Agents async tools reaches.**

It reaches all three. For async tools in Claude Managed Agents, a beta feature that lets an agent keep working and replying while its tool calls run, the data handling terms name these applicable endpoints:

* `/v1/agents`
* `/v1/sessions`
* `/v1/environments`

On those endpoints, the HIPAA status is "Not eligible." The status for zero data retention (ZDR) is "Not eligible" as well, with a single exception: self-hosted Managed Agents under Legacy ZDR. Turning async tools on at session creation doesn't narrow the scope to `/v1/sessions`, because the agent and environment endpoints appear on the same list.